**Building Blocks**

"Building Blocks" is an Anthropic Code with Claude workshop in `building-blocks/` of the GitHub repository `anthropics/cwc-workshops`. It consists of six short Python programs written against the plain Messages API, one per Claude developer platform feature. The features are code execution with the Files API, programmatic tool calling, tool search, the advisor tool, effort, and the memory tool with context editing. Each file has one line to change and run again, so participants can follow along on a laptop.